An automation engineer reading through the Claude for Manufacturing plugin wants to find where the rules for approvals, figures and dashboards are kept for the quality workflow.

The `inspection-to-capa` skill loads five shared files at set points:

- `../../shared/contracts/ncr.md` covers the handoff of the nonconformance report (NCR) and what blocks the `root-cause-capa` skill.
- `../../shared/command-center.md` covers the Quality page and when "updated" may be said.
- `../../shared/live-dashboard.md` covers the Quality Register of open corrective actions: one row per NCR, the banner and the fallback.
- `../../shared/computed-figures.md` loads before any figure is stated and covers the figures block.
- `../../shared/approval-gates.md` loads at both gates, and covers the rule that a gate is a pause and how to say where the chain stopped.

The paths are relative to the skill's own folder.